**Briefing: Claude for Google Workspace enters public beta (October 6, 2026)**

*What was announced.* Anthropic's Claude changelog entry of October 6, 2026, titled "Claude now works inside Google Docs, Sheets, and Slides," announced that the Claude for Google Workspace add-on was in public beta. The beta covered all paid plans. The entry lists the product as Claude and the feature as Plugins.

*What it looks like.* The add-on opens Claude in a sidebar. That panel sits next to whichever of the three file types the user is working on: a doc in Google Docs, a sheet in Google Sheets, or a deck in Google Slides.

*Who has the last word on an edit.* By default, the user does. The add-on's default mode is called "Ask before edits." In this mode, each change that Claude proposes is shown as an approval card, and Claude waits for the user's approval.

*What Enterprise customers should note.* Three Enterprise capabilities extend to the add-on as well:

- the Compliance API
- customer-managed encryption keys
- OpenTelemetry audit export

Anthropic states this coverage specifically for the Enterprise plan, so its scope is narrower than the beta itself, which was open to every paid plan.

*Status.* At the time of the announcement, Claude for Google Workspace was a public beta release.